**Q: We use Claude Fable 5.2 for long research jobs and also for quick follow-up questions. I'd love to tune how hard it thinks and what we spend. What's the knob for that?**

Use the effort parameter. On Claude Fable 5.2 (`claude-fable-5-2`), effort is the control for three things together: thinking depth, latency, and cost. The model uses adaptive thinking, a mode in which it decides how much to think, and effort steers that decision. Because adaptive thinking is always on for this model, effort is how you shape it.

Choose a level for each workload. Your research jobs and your follow-up questions are two workloads, so give each its own choice. A Claude API request that doesn't set effort gets the Claude Fable 5.2 default, `high`.